**Members, invites, groups, and custom roles on claude.ai organizations**

Programmatic management of members, invites, groups, and custom roles in a Claude Enterprise (claude.ai) organization stopped being a beta feature on August 19, 2026. Tooling that sent `anthropic-beta: ce-user-management-2026-07-13` with its custom-role or group calls could keep the header, which was accepted as before, or remove it, since it was no longer required. These four resources make up the user-management endpoints of the Admin API.